**Where "low", "medium" and "high" go in a Claude API request**

The values `"low"`, `"medium"` and `"high"` are the three levels that the Claude Cookbook's latency optimization notebook compares while looking for a fast configuration that stays accurate. Each request states its own level, and the middle one is the default for Claude Opus 5.5. In the Anthropic Python SDK the value is nested one level down rather than passed as a top-level argument:

```python
output_config={"effort": "medium"}
```

The setting is named effort, and `output_config` is the request parameter that holds it.